**Switching clouds: does risk detection come along?**

*We run self-hosted Claude Managed Agents on Amazon Bedrock and might move inference to Microsoft or Google.*

Both destinations are supported. Risk detection works with four inference providers: the Claude API, Amazon Bedrock, Claude Models on Google Cloud (Google managed), and Microsoft Foundry. The two you're considering are the ones that come with an extra step.

On Google Cloud, the organization policy `constraints/vertexai.allowedPartnerModelFeatures` has to allow this value:

```
publishers/anthropic/models/claude-haiku-5-5:structured_outputs
```

On Microsoft Foundry, compare your deployment's name with the model ID. If they differ, map the model ID. That step applies only when the names don't match.